**Why does my idle-driven handler hang in a Managed Agents session with async tools?**

*My code answers tool calls only on `session.status_idle`. That has always worked, but with async tools the event sometimes doesn't show up, and other times a tool runs twice.*

With async tools in Claude Managed Agents (beta), the agent can keep working while a call waits for you. The idle event may therefore arrive much later or not at all, and its `stop_reason.event_ids` list can miss calls.

Respond to each call when its own event arrives, such as `agent.custom_tool_use`, after checking `evaluated_permission`. The double execution has a separate cause: several idle events can list the same call. Track which calls you've handled so each one runs only once.